A consultant documenting a design agency's infrastructure reaches the part that controls whether Claude is on in Slack and where its sessions run. She has to record which field identifies a parent channel when a setting comes from one, and she first searches for a field with "parent" in its own name.

The word is in the block's name instead. In the `anthropic_beta_claude_tag_slack_workspace` resource of the Anthropic Terraform provider, which is in public beta, `sources` reports the settings level each setting comes from. Both `sources.enabled.slack_parent_channel` and `sources.environment_id.slack_parent_channel` expose a read-only string called `slack_channel_id`:

```
sources.enabled.slack_parent_channel.slack_channel_id
sources.environment_id.slack_parent_channel.slack_channel_id
```

That string holds the parent channel's identifier, which starts with `slch_`. The `slack_channel` level uses the same field name for the channel itself, so her notes need the full path to keep the two apart.